Two Claude API requests can make similar tool calls in a container and still be billed differently. One pays only for input and output tokens at standard prices, while the other also accrues execution time, a measure kept apart from token usage. The deciding factor is whether the request includes `web_fetch_20260209`, `web_search_20260209`, or a later version of either. With one of them present, no execution time is charged; with both absent, time-based billing applies. This rule governs the code execution tool.